Coming from a cryptocurrency hobby project, a developer at a comic-book publisher reaches for the elliptic curve he knows best when creating keys. The keys are for a root and a server certificate that will let Claude reach the release-calendar tool.

His favorite curve is not on the list for an MCP tunnel in Claude Enterprise. Wherever his own certificates use ECDSA, the curve must be a named curve, and one of three: P-256, P-384, or P-521. The rule covers the key of the certificate authority (CA) that he provides, and it equally covers the key of any server certificate that he issues. Since his CA is new, the recommended choice is ECDSA P-384, so he regenerates the root's key on that curve and creates the server key on P-256.